**`tools.agent_toolset_20260401.configs.web_fetch`**

`web_fetch` is the per-tool entry that configures the URL-fetching tool in `anthropic_beta_agent`, the Anthropic Terraform provider's resource for a Managed Agents agent. It sits at `tools.agent_toolset_20260401.configs.web_fetch` and accepts six attributes, all optional: `allowed_domains`, `blocked_domains`, `enabled`, `max_content_tokens`, `permission_policy` and `url_sources`. The two domain lists cannot be combined.

```terraform
tools = [{
  agent_toolset_20260401 = {
    configs = [{
      web_fetch = {
        enabled           = true
        allowed_domains   = ["docs.example.com"]
        permission_policy = { always_ask = {} }
      }
    }]
  }
}]
```